**Q: Steps to resume a broken stream on Claude 4.5 or an older model? Specifically, where does the partial text go?**

It goes in an assistant message. For Claude 4.5 and earlier models on the Messages API, recovery has three steps:

1. Save all the content that arrived successfully before the error.
2. Build a new API request that includes this partial response as the beginning of a new assistant message.
3. Stream the new request to receive the rest of the response from where it broke off.

Step 2 is version-specific. On Claude 4.6 and later, you send a user message containing the partial response and an instruction to continue. Also, don't continue an interrupted stream that used structured outputs or strict tools. Throw away its partial output and send the request again.